**Tool pattern of the Commerce Layer Metrics MCP server**

The Commerce Layer Metrics MCP server, a plugin in the Claude marketplace, repeats one pattern across three resources: orders, carts and returns. Each resource gets four tool types, named breakdown, date-breakdown, search and stats, which makes twelve tools of this form. A tool name joins the resource and the type with a hyphen. For orders, the four tools are:

- `orders-breakdown`
- `orders-date-breakdown`
- `orders-search`
- `orders-stats`